**Do Managed Agents endpoints need their own error parser?**

*I already handle Anthropic API errors. Being a beta, does Managed Agents return some different shape?*

Claude Managed Agents endpoints use the standard Anthropic API error format. A failure comes back as an HTTP status code with a JSON body containing `type`, `error` and `request_id`:

```json
{
  "type": "error",
  "error": {
    "type": "invalid_request_error",
    "message": "Description of what went wrong"
  },
  "request_id": "req_011CRv1W3XQ8XpFikNYG7RnE"
}
```

Note the two `type` fields. The outer one reads `"error"`, while the inner `error.type` tells you which kind of error happened, such as `invalid_request_error` with status 400 or `not_found_error` with status 404.